**What does `ReadOnly` mean on a Claude Tag Bundle credential? I'm seeing it in C#.**

When it's `true`, the Claude Tag API (beta, Claude Enterprise organizations only) can neither update nor delete that credential. One example is a credential of a type that the API can't add. Have any rotation or removal code check the flag before it acts, and delete a read-only credential in claude.ai instead.

The spelling depends on the language. The API field is `read_only`, the C# and Go SDKs call it `ReadOnly`, and the Java and PHP SDKs call it `readOnly`. All three spellings carry the same meaning.